**Failed turns in the Claude tab behind a proxy**

Turns in the Claude tab can fail in Manual mode when requests asking for the inference provider's shell-command review are refused on their way to the provider. Claude Desktop 19.39161.1 or later makes these requests, including on Amazon Bedrock Mantle. If your organization routes traffic itself, the remedy is to forward every request without modification through your own proxy.